**Questions and answers about the Tableau plugin for Claude**

*Who makes the Tableau plugin?*
Salesforce, Inc. makes it. The plugin's entry in the Claude marketplace gives the credit as "Made by Salesforce, Inc."

*Does the listing carry any mark from Anthropic?*
Yes. The Tableau plugin is marked "Anthropic verified." That label is separate from the maker credit, which goes to Salesforce, Inc.

*What can someone do with it?*
According to its marketplace listing, the plugin lets users explore Tableau content, generate Tableau workbooks and modify Tableau workbooks.

*Can it change a workbook, or only create one?*
It can do both. The description uses the wording "generate/modify Tableau workbooks," which covers producing a workbook as well as altering one.

*How does the plugin do this work?*
It works through the hosted Tableau MCP server. That server is the channel the listing names for exploring content and for generating or modifying workbooks.

*Where is the plugin listed?*
The Tableau plugin has its own page in the Claude marketplace on claude.com, at https://claude.com/marketplace/plugins/tableau.